**Going back to a cloud provider without losing Claude Enterprise work**

Where IT left the cloud provider available, Claude Desktop launches with that provider each time it starts without a Claude Enterprise login. A user can rely on this to switch back, and their Claude Enterprise work is preserved for later. Claude may request a fresh sign-in to the cloud provider. The switch consists of quitting and reopening the app after choosing the account menu's **Log out**.